Before planning to summarize old turns while preserving new ones verbatim, check the model ID. On the Claude API, the one supported Haiku model is `claude-haiku-5-5`. Sonnet users can choose `claude-sonnet-4-6`, `claude-sonnet-5`, `claude-sonnet-5-5` or `claude-sonnet-5-6`. The Opus options are `claude-opus-4-6`, `claude-opus-4-7`, `claude-opus-4-8`, `claude-opus-5`, `claude-opus-5-5` and `claude-opus-5-6`. Also supported are `claude-mythos-preview`, `claude-mythos-5`, `claude-mythos-5-1`, `claude-mythos-5-2`, `claude-fable-5`, `claude-fable-5-1` and `claude-fable-5-2`. These models work with keep-tail compaction, a beta feature enabled by the header `compact-2026-09-04`.